Data foundations, in Anthropic's June 3, 2026 article "How Anthropic enables self-service data analytics with Claude", include the data models, transforms, tests and tables in a data warehouse, along with the metadata describing them. The article calls strong data foundations the most important aspect of ensuring that analytics agents are accurate. It adds that standard data engineering and data quality practices all still apply, naming dimensional modeling, shift-left testing, and freshness and completeness checks on critical pipelines.